**The 2-second threshold for a pinned PAC answer**

After 2 seconds without an answer from a pinned proxy auto-configuration script, a new session in Claude Desktop on 3P reuses a proxy that the script previously gave for the inference endpoint. Should that earlier proxy block the endpoint, the requests fail. Two cases lead to direct connections: no proxy has been named by the time the session starts, or the script permits `DIRECT` while the proxy accepts no connection. This behavior applies to Claude Desktop 20.24353.0 or later with a script set through the managed key `egressProxyPacUrl`.